**Web Fetch refuses everything on a fresh setup. Why?**

*Claude Desktop on 3P, Claude tab. I never configured any blocklist.*

It works from an allowlist, not a blocklist. In the Claude tab of Claude Desktop on third-party (3P), the app checks every Web Fetch request against the `allowedEgressHosts` key before sending it, and it refuses every fetch while that key is unset or empty. Redirect targets are checked too, so a listed host that redirects to an unlisted one still fails.

There is one exception. If your organization routes Web Fetch through its own MCP server, that server makes the requests instead, and `allowedEgressHosts` doesn't limit them.